The Claude Enterprise plan includes Claude Cowork, in which Claude works in the files and tools a user chooses and completes multi-step tasks from start to finish. Anthropic lists four things as available on Enterprise: admin controls, usage analytics, the Analytics API and OpenTelemetry observability. Usage limits apply, and plans are subject to change at Anthropic's discretion.